One tool is all that appears in the Claude marketplace listing for the plugin that gives Claude Desktop, Claude Code, Cursor, Codex and other AI tools access to Mac clipboard history and pinboards. The tool's name is:

```
paste_status
```

The plugin whose listing names it is Pasteapp, made by Paste Team ApS.